Marta analyzes microscopy images on an Apple silicon Mac and wants Claude's code to use its graphics chip.

Claude Science allows this. In the Claude desktop app, she selects **Also let code use your GPU** while turning on **Run directly on this Mac**. If that setting is already on, she switches it off and on again. With the GPU on, code can escape the sandbox that normally confines it and do anything she can on the Mac.

If the option isn't shown, she connects the Mac with remote control instead. She answers yes when setup asks to let code use the GPU, and yes again if it asks to restart Claude Science, which stops any running code. In the new chat, she asks Claude to check that its code can use the GPU.

For a Mac connected over SSH, she asks Claude how to turn the GPU on.